Months after launch, a bike rental app's MCP server gains a new scope for fleet repairs. The Keycloak administrator creates its role and client scope and attaches it to the deployment's client. Two agents in the app's self-hosted Claude Managed Agents deployment should use it, and both already have Keycloak users.

One step remains, and it applies only to scopes added after the first setup of a realm that accepts workload authorization grants. The administrator assigns the new scope's role to any users that the scope's agents already have. During first setup this step is skipped, and roles are assigned as users are added.

Afterward comes the role removal test: take only one role at a time off a test agent's user, call a tool that needs it, and look for `did not accept` in the deployment log.